**Does policy-starter ask what I want before writing? I heard I get to choose the sections myself.**

You heard right. The policy-starter skill in Anthropic's ai-governance-legal plugin tells Claude to run a scope interview first, with the instruction "Do not skip to drafting." The interview covers three things: which sections the AI usage policy needs, who its audience is, and what the deployment context is, such as a law firm or an in-house legal team.

Claude is told to ask which sections are needed and let you pick, then build each one you chose. The skill states its reasoning in one line: "A policy that tries to cover everything covers nothing."